Before a ticket's summary and intent can be parsed, the code needs Claude's reply as a string. Anthropic's ticket routing example for the Python SDK selects that string by block type, keeping the earliest `text` block and defaulting to `""` if there is none. A generator over `message.content`, the response's content blocks, is passed to Python's `next`:

```python
summary_and_intent = next(
    (block.text for block in message.content if block.type == "text"), ""
)
```